**Why warming a cache gains nothing in batch processing**

Time-to-first-token is what prompt cache pre-warming on the Claude API improves, and batch work has no such concern. Timing works against the idea as well: whatever a batch writes to the cache has a limited lifetime and would probably be gone when the follow-up call arrives. For these reasons, a developer who places a `max_tokens: 0` warm-up among batched items sees it refused, because Message Batches does not allow that value.